**Is a supported model on the main agent enough?**

Not when that agent lists predefined agents for its subagents or workflows. Each of those listed agents must run a supported model too. Besides model support on the configured agent and the agents it lists, a developer needs an agent environment and an SDK or CLI updated to its latest version. Together these are the prerequisites for async tools, the Claude Managed Agents (beta) feature that keeps an agent responsive while its tool calls are running.